**Giving the server a cloud identity on Kubernetes**

To let a self-hosted Claude Managed Agents server on Kubernetes authenticate to a cloud provider, use workload identity. Start by looking up the cloud's workload identity annotation in the server chart's `values.yaml`, then create a service account that carries it. Point the chart at that account by putting its name in `server.serviceAccountName`. Installs on Azure Kubernetes Service need one more step, which is setting `server.azureWorkloadIdentity` to `true`.